**`timeoutMs` in `claude-code/testing`**

`timeoutMs` is a field of the options object that `test()` accepts when testing a Claude Code mod. It sets how many milliseconds the test may run, and the default is 5000. Once a test goes past its timeout, it fails with an error such as `timed out after 5000 ms`. The object holding the field goes between the test's name and its body, as in this 10-second example:

```typescript
test('slow case', { timeoutMs: 10000 }, async ($, on) => {
  // test body
})
```